**Q: I saw that Runway Agent usage jumped about 23% after a model switch. That's just new signups, isn't it?**

No, the increase came with the same number of people. Anthropic's case study on Runway reports that in the four weeks after Claude Sonnet 5.5 became the default reasoning layer in Runway Agent, weekly tasks rose about 23% among the same cohort of users, and costs fell as well. A separate measure covers a longer window: since July, the share of Runway Agent video sessions that end as a finished, multi-shot piece has gone up by about 20%.